When message threads fail to resume and tool runners disregard your resume limits in the Anthropic Ruby SDK, check whether the auto-resume middleware is wrapped inside another middleware. Listed directly in `middleware`, it makes threads resume within its limits. Three kinds of request are outside its reach regardless: batches, `count_tokens`, and requests that set `thread` themselves. Any of those that needs the resumption beta has to name it explicitly:

```ruby
betas: ["resumption-2026-10-08"]
```

The middleware in question is the beta `Anthropic::BetaAutoResumeMiddleware`.